Validation of `event_deltas[]`, the preview opt-in parameter on Claude Managed Agents (beta) stream endpoints, has two rules. Every value must be either `agent.message` or `agent.thinking`, and a request may carry no more than 100 values. Breaking either rule returns a 400 error. Passing `session.status_running`, for example, is rejected even though it is a real event type, because it is not one of the two previewable types.